**A silent step down that error logs won't show**

A migration from Claude Sonnet 4.6, Claude Sonnet 5 or Claude Sonnet 5.5 can pass with every call succeeding and still run differently. Requests that relied on the old model's unstated setting ran at `high`; on Claude Sonnet 5.6 the same requests run at `medium`. Look for calls that leave the level unset, then pick one of two fixes: pin them to `high`, or test a few levels on the workload. The value that changed is the default effort.